**A year of outdoor-gear demand, as StockPilot's forecasting skill lays it out**

The `forecasting` skill belongs to the StockPilot workshop (Workshop W5, Code with Claude 2026), found under `agent-decomposition` in anthropics/cwc-workshops. It covers how to forecast demand for a SKU and when a subagent should do so, and it is meant to load for tasks about promos, seasonal SKUs, or phrases like "forecast", "how much will we sell" and "next month". A seasonal calendar lets the agent sanity-check its numbers.

- **Jan–Feb:** Volume is at its lowest, which makes the period good for cycle counts.
- **Mar–May:** Footwear, packs, rain shells and trekking poles run at 1.3–1.6× baseline.
- **Jun–Aug:** Tents, sleeping, stoves and water filtration reach 1.5–2.0× in the peak quarter.
- **Sep–Oct:** Insulated apparel, optics and headlamps lift while tents and footwear taper.
- **Nov–Dec:** Promos are heaviest, so promo flags should be confirmed.

A rolling mean lags a seasonal turn. When a forecast horizon crosses one of these boundaries, the skill says to lean on the subagent path and mention the season.

Promos have a timeline of their own. Before one starts, the rolling mean shows only pre-promo demand, so the skill says not to depend on it alone and names promos the most common cause of under-ordering. The agent should look back 12 months for a comparable promo on the same SKU and use that uplift; if there is none, the subagent should return `flags: ["promo_uplift_uncertain"]` with a confidence well under 0.6. Uncertain lift defaults to review rather than auto-ordering, on the reasoning that over-ordering on a promo is recoverable while under-ordering is a stockout during peak attention. If the end date is known, the agent accounts for the post-promo dip so the channel isn't overstocked the week after.